A citation can support some of a claim while leaving the rest unsupported, and spotting that requires an element-by-element comparison between what the brief asserts and what the cited material really holds. This kind of error is called partial support. Brief-section-drafter, the skill in Anthropic's claude-for-legal repository for drafting brief sections, ranks partial support as the hardest citation error to catch in a cite-check.